`budget.limit.max_list_cost.amount` is a required string in the `anthropic_beta_deployment` resource of the Anthropic Terraform provider, where `max_list_cost` caps the list cost of a session. The value counts minor units of the currency and is written as an integer decimal with no leading zeros. "2500" therefore means $25.00, and "50" means fifty cents. The type is a string rather than a number so that no float rounding is ever applied.

```terraform
max_list_cost = {
  amount   = "2500"
  currency = "USD"
}
```